From a shell with an API key stored in `ANTHROPIC_API_KEY`, one curl command retrieves the first page of an organization's Workspaces from `api.anthropic.com`. The key is presented as a bearer token in the `Authorization` header, and a second header gives the version `2026-10-21`. The command makes a GET request to `/v1/organizations/workspaces`, the Claude API's beta List Workspaces endpoint.

```bash
curl https://api.anthropic.com/v1/organizations/workspaces \
    -H 'anthropic-version: 2026-10-21' \
    -H "Authorization: Bearer $ANTHROPIC_API_KEY"
```